**Can someone show me a complete example of a Claude API federation rule for an EKS pod?**

A Workload Identity Federation rule decides which identity tokens map to an Anthropic service account. For EKS it matches two things: the Kubernetes `sub` claim, shaped `system:serviceaccount:<namespace>:<service-account-name>`, and the audience `https://api.anthropic.com`. This rule covers the `inference-worker` service account in the `inference` namespace:

```json
{
  "name": "prod-inference",
  "issuer_id": "fdis_...",
  "match": {
    "subject_prefix": "system:serviceaccount:inference:inference-worker",
    "audience": "https://api.anthropic.com"
  },
  "target": { "type": "service_account", "service_account_id": "svac_..." },
  "workspace_id": "wrkspc_...",
  "oauth_scope": "workspace:developer",
  "token_lifetime_seconds": 3600
}
```

Fill `issuer_id` with the ID of your cluster's registered issuer, and substitute your own service account and workspace IDs.